**Is there a way for our company's identity provider to vouch for employees to a vendor's MCP server, so that nobody in Claude Desktop on 3P has to connect by hand? And whose client ID do I use, ours?**

The setting is `oauth.enterpriseManaged`, a boolean in a remote `managedMcpServers` entry with "Bring your own client" OAuth. Your identity provider confirms each person to that server, so nobody presses Connect. If it can't confirm someone, that person presses Connect.

The client ID isn't yours. `clientId`, one `authorizationServer` and an API `scope` are required, and all three come from the connector's service. The app's own sign-in (`inferenceIdpOidc` or `bootstrapOidc`) and your identity provider have further requirements.

```json
{
  "oauth": {
    "clientId": "<service-client-id>",
    "authorizationServer": ["https://auth.example.com"],
    "scope": "<api-scope>",
    "enterpriseManaged": true
  }
}
```